**Finding a project's instructions, docs and knowledge size**

A project's knowledge size and its maximum are both available to a TypeScript Agent SDK application as numbers, `knowledge_size` and `max_knowledge_size`, inside an object called `knowledge`. The same result gives the project's `name`, `description` and `instructions`, along with a `docs` array whose entries pair a `path` with `created_at`. Two further arrays, `files` and `sync_sources`, may or may not be present. All of this is the `ProjectsOutput` variant that the `Projects` tool returns when `method` is `project_info`.